Every order sheet from a wholesale bakery's ordering app is saved as `export.csv`, whatever it contains. The developer would like to skip choosing a sandbox location for each one and wonders whether the agent will still know flour orders from delivery routes.

A file resource in Claude Managed Agents (beta, header `managed-agents-2026-04-01`) does not need a `mount_path`. When it is omitted, the file is placed at `/mnt/session/uploads/<file_id>`. The upload should carry a descriptive filename so the agent can identify the file, which means renaming the sheet before sending it to the Files API. With the Python SDK:

```python
file = client.files.upload(file=Path("flour_orders_by_shop.csv"))

session = client.beta.sessions.create(
    agent=agent.id,
    environment_id=environment.id,
    resources=[{"type": "file", "file_id": file.id}],
)
```

A name like `flour_orders_by_shop.csv` tells the agent what it has, where `export.csv` does not.